**Q: The Gadget Flow plugin for Claude is just a connector to the website, with no skills bundled in. Correct?**

No, it includes both. The Gadget Flow plugin in the Claude marketplace comes with one connector, named Gadgetflow, which connects to thegadgetflow.com. Alongside that connector it includes four skills, each covering one kind of shopping request: compare-gadgets, filter-gadgets, find-gadgets and share-gadgets. In brief, find-gadgets looks for products and gift ideas, filter-gadgets narrows products by criteria such as budget or brand, compare-gadgets sets products side by side, and share-gadgets produces a short list with Gadget Flow links that can be copied and passed to someone else.